**Excluded MCP tools: where the reason goes**

Tool exclusion in Claude Code, which removes a Model Context Protocol (MCP) tool whose input schema breaks a rule the API enforces, is reported in two places. The reason is written to the server's log, and Claude is told which tools were excluded and why. A user can therefore ask Claude directly why a tool is missing. Exclusion isn't permanent: once the schema is fixed on the server, the tool returns the next time Claude Code loads that server's tools.